**Porting note: Managed Agents event fields in Java, PHP, C# and Go**

Moving a Claude Managed Agents (beta) stream reader between SDK languages means renaming fields and parameters. The table gives the spellings that differ.

| Base name | Java | PHP | C# and Go |
| --- | --- | --- | --- |
| `workflow_run_id` | `workflowRunId` | `workflowRunID` | `WorkflowRunID` |
| `workflow_run_phase_id` | `workflowRunPhaseId` | `workflowRunPhaseID` | `WorkflowRunPhaseID` |
| `phase_started_id` | `phaseStartedId` | `phaseStartedID` | `PhaseStartedID` |
| `model_usage` | `modelUsage` | `modelUsage` | `ModelUsage` |
| `event_id` | `eventId` | `eventID` | `EventID` |
| `event_deltas` | `eventDeltas` | `eventDeltas` | `EventDeltas` |

**Workflow fields.** With dynamic workflows on for the session's agent, the stream carries `workflow_run.created`, `workflow_run.status_running`, `workflow_run.status_idle`, `workflow_run.status_ended`, `workflow_run.error`, `workflow_run.phase_started` and `workflow_run.phase_ended`. Every one has the run ID field. Both phase events, sent on entering and on leaving a phase, also have the phase ID, but only `workflow_run.phase_ended` has `phase_started_id`.

**An absent run ID.** `workflow_run.error` covers both a run's error and a start that the server refused. If no run was created, a Go reader sees `""` and a Java reader sees `Optional.empty()`, where JSON shows `null`, Python `None` and Ruby `nil`.

**Token counts.** `model_usage` belongs to `span.model_request_end`, the marker for a finished model inference call.

**Previews.** `event_deltas` is a request parameter and not an event field. It opts a session-level or per-thread stream connection into preview events, which are never saved to history. It is written `event_deltas[]` in curl and `--event-delta` in the CLI. The resulting `event_delta` events use `event_id` to name the event that their incremental content belongs to.